**Tracked changes mode in Claude for Word**

Tracked changes mode is a feature of Claude for Word, the Microsoft Word add-in for Pro, Max, Team, and Enterprise plans. Once the user enters this mode, Claude's edits land as tracked revisions. The original text stays visible as a deletion, the new text appears as an insertion, and both can be reviewed in Word's native review pane. Users should review every edit before accepting it.